**Q: Auto mode in Claude Code showed me a notice about falling back to billed classifier requests. A teammate says that fallback is going away. Is that right?**

Your teammate is right. In Claude Code 2.1.327, the wording of auto mode's notice about falling back to billed classifier requests was changed to say that an upcoming release removes the fallback. The notice also describes the consequence: each action that the fallback would have checked will be asked about or denied.

Note the timing. Version 2.1.327 changed the notice, and it placed the removal itself in an upcoming release. The 2.1.327 changelog entry doesn't give the version number of that release.